To keep updating itself, Claude Desktop on third-party (3P) reads an update feed and then downloads update binaries. The binaries come from `downloads.claude.ai`. The feed comes from `claude.ai` and `api.anthropic.com`, with `api.anthropic.com` also serving the feed on Linux, unless `updateViaUpdatesHost` switches the feed to `releases.claude.com`. A perimeter firewall has to let devices reach these hosts over HTTPS on port 443 for as long as `disableAutoUpdates` is `false`.